**Q: I want Claude Code to build me an interactive page for putting together SQL queries. Does the Playground plugin have anything for that?**

Yes. The Playground plugin for Claude Code has a playground skill, and one of its templates, data-explorer, fits this case. A playground is a self-contained HTML file with controls, a live preview and a prompt that you copy back into Claude. The data-explorer template is meant for playgrounds about data queries, APIs, pipelines or structured configuration, such as SQL builders, API designers, regex builders, pipeline visuals and cron schedules. It lives in the GitHub repository anthropics/claude-plugins-official, at `plugins/playground/skills/playground/templates/data-explorer.md`. The skill's templates also include design-playground, concept-map and document-critique.